Residents of a small city ask its recycling chatbot, built on the Claude API, whether greasy pizza boxes belong in the blue bin. One resident is told yes and a neighbor is told no. The prompt says only "answer recycling questions", so nothing ties a reply to this city's rules.

Retrieval addresses this. For chatbots, knowledge bases and other tasks that need consistent context, retrieval grounds Claude's responses in a fixed information set: a body of reference text placed in the prompt for Claude to answer from. The goal is consistent content, so the same question draws on the same facts.

The developer supplies the city's sorting rules as entries and tells Claude to consult them:

```text
<kb>
  <entry>
    <id>1</id>
    <title>Pizza boxes</title>
    <content>Greasy boxes go in the green compost bin.</content>
  </entry>
</kb>

When helping users, always check the knowledge base first.
```